**Introduction to Model Context Protocol (Claude Academy course)**

Introduction to Model Context Protocol is a course on Claude Academy. Learners in the course build MCP servers and MCP clients, and they do so with the Python SDK. MCP stands for Model Context Protocol, which connects Claude to outside services and data so that a developer need not define and run every tool. The course is a suggested next step after learning tool use with the Messages API.